A team that wants scan findings delivered into the tools it already uses can receive them through an API, and people working in claude.ai or Claude Code can use an MCP connector. Both routes belong to Claude Security, according to the changelog entry that Anthropic published on October 21, 2026 for the beta version that keeps scanning as code changes.